A language-tutoring app resends a long curriculum with each lesson turn. The founder is comparing Claude models and wants a dollar figure for rereading that stored curriculum, since most of the app's input will be repeated text.

The relevant number is the cache hit price in prompt caching on the Claude API: what a request pays when it retrieves previously stored prompt content. The price depends on the model. Per million tokens, in USD:

| Models | Cache hit price |
| --- | --- |
| Claude Fable 5.2, Claude Mythos 5.2 | $0.20 |
| Claude Fable 5.1, Claude Mythos 5.1 | $0.25 |
| Claude Opus 5.6, Claude Opus 5.5 | $0.20 |
| Claude Sonnet 5.6, Claude Sonnet 5.5 | $0.10 |

Ten million cached curriculum tokens therefore cost $1 to read on Claude Sonnet 5.6 and $2 on Claude Opus 5.6 or Claude Fable 5.2. Cache writes and output tokens are billed separately.